**The `name` body parameter of Create RBAC Group**

`name` is the single body parameter of the Claude API's Create RBAC Group endpoint, `POST /v1/organizations/rbac_groups`. It is a string that sets the name of the new RBAC Group, with a minimum length of 1 and a maximum length of 255 characters. The endpoint belongs to the RBAC Groups API, which is for Claude Enterprise organizations only.

```json
{
  "name": "Engineering"
}
```